An open-source framework for tabletop game-master bots needs a default model. Contributors deploy it on whatever cloud they have, and long campaigns depend on summarizing old sessions while replaying the latest scenes verbatim.

That technique is keep-tail compaction, in beta under `compact-2026-09-04`. Six models support it on every listed platform, so any of them works as a portable default: Claude Opus 5.5, Claude Opus 5, Claude Opus 4.8, Claude Sonnet 5.5, Claude Sonnet 5 and Claude Haiku 5.5. "Every platform" means the Claude API, Amazon Bedrock, Amazon Bedrock (bedrock-runtime), Claude Platform on AWS, Claude Models on Google Cloud (Google managed), and Microsoft Foundry, whether hosted on Anthropic or on Azure. Other supported models are missing from at least one list. Contributors on bedrock-runtime use the InvokeModel API and send the beta in the request body.